Workload Identity Federation has a prerequisite: three resources must exist in the Claude Console before any workload can trade an identity provider's JWT for a Claude API token.

- A federation issuer (`fdis_...`) names the provider that signs the JWTs.
- A federation rule (`fdrl_...`) describes what the claims in a JWT must look like.
- A service account (`svac_...`) is the identity that the resulting token acts as.

With any of the three missing, the workload cannot federate.